**Claude Desktop 20.12914.0 and scheduled tasks in Auto mode**

Claude Desktop 20.12914.0 or later, on 3P (third-party deployments), gives the safety classifier two more decisions in Auto mode in the Claude tab on macOS and Linux. The classifier, not a prompt, decides whether Claude can start one of the user's scheduled tasks right away, and whether a scheduled run can pause its own task. The `"ask"` and `"blocked"` policies that the organization has set still apply.